Investigating Claude misuse across full sessions, with usage monitoring and AI risk assessed in the context of data, points to Varonis among the Claude Compliance API integrations. Detecting malicious and suspicious activity in user interactions with Claude Enterprise is the purpose of Tenable's integration. Security insights that give full context for governance and policy enforcement, so teams can monitor, manage, and safely scale Claude adoption, come from Vero Security. In Claude Enterprise, only the Primary Owner can turn the API on.